`tail_serial.py` is the log-watching script among the Cardputer Buddy dev loop tools in `buddy/scripts/`. The `cardputer-buddy` skill in Anthropic's cwc-makers plugin gives this command for watching the logs of a Cardputer-Adv, where `<PORT>` is replaced by the port that `detect.py` reported on its last run:

```bash
python3 buddy/scripts/tail_serial.py --port <PORT>
```